Tomás, who does QA for a fitness company, can reproduce a failed class join on his laptop and his phone, but he has too little detail to file a useful bug. The classes use the Zoom Meeting SDK Web.

Debug logging is turned on with `debug: true`, and the call depends on the view. In Client View it goes to `ZoomMtg.init()` and logs to the console; in Component View it goes to `client.init()`.

```javascript
// Client View
ZoomMtg.init({
  debug: true,  // Logs to console
});

// Component View
client.init({
  debug: true,
});
```

For the phone, the troubleshooting guide in the partner-built Zoom plugin recommends vConsole, created only on mobile devices:

```javascript
if (/iPhone|iPad|iPod|Android/i.test(navigator.userAgent)) {
  const vConsole = new VConsole();
}
```